**Review comments on a configuration script for Claude Opus 5.6 on Agent Platform**

The script under review configures `claude-opus-5-6` on Claude Models on Google Cloud (Google managed). It sends two `setPublisherModelConfig` requests for the `global` location. The first sets `publisherModelConfig.dataSharingEnabledProvider` to `ANTHROPIC`, and the second changes request-response logging. Neither one includes `updateMask`.

**Comment 1, data-sharing request.** Add `updateMask` with the value `dataSharingEnabledProvider`. As written, the request replaces the other settings for this model, including the logging configuration.

**Comment 2, logging request.** Set `updateMask` to `loggingConfig`. Logging and data sharing are independent settings, and this mask is how you keep data sharing on while changing logging. That matters because Claude Opus 5.6 answers with a 403 error containing `requires data sharing` until sharing is turned on. The exemption covers projects approved to use the model with zero data retention.

**Comment 3, locations.** The service also sends traffic to `us`. Data sharing is set for each location that you use, so the script needs a data-sharing request for `us` too.

**Comment 4, an inaccurate note.** A note in the script claims that logging exposes prompts to Anthropic. Enabling Agent Platform's request-response logging service gives neither Google nor Anthropic any access to your content. Data sharing is the setting that gives Anthropic access to prompts to Claude Opus 5.6 and its responses.

**Comment 5, log retention.** The script's notes mention keeping logs for one week. Anthropic recommends holding at least the last 30 days, which helps with understanding activity and investigating possible misuse.